**After an acquisition we have a second Claude Platform on AWS organization. I'm signed in to the Claude Console for the first. Can I hop over without logging out?**

You can't. The Claude Console doesn't support organization switching for Claude Platform on AWS, and your session is scoped to the organization you signed in to.

To reach the other one, sign out of the Claude Console. Then reauthenticate through the AWS Console using the IAM role for the AWS account that the second organization belongs to. Returning to the first organization takes the same steps: sign out again and come back in through the AWS Console with the IAM role for its account.